**Troubleshooting Claude Slides: wrong content, wrong look, wrong format, or no Slides at all**

Claude Slides is the feature that builds a deck you can edit, present and download beside a conversation with Claude. Five common problems each have a specific remedy.

**Symptom: the deck is generic and misses your points.**
Claude had little to work from. Hand over your notes, the source file or the earlier conversation, then repeat the request.

**Symptom: the fonts and colors aren't your brand's.**
A design system is what lets Claude build in your brand's fonts and colors. Look in the message box under + > Design system and check which one is selected.

**Symptom: you received a PowerPoint file but wanted a deck to edit in Claude.**
Tell Claude: "Make this a Slides deck." Should that fail, confirm that you're able to start a deck under Artifacts > Make something new.

**Symptom: you received a deck in Claude but wanted a PowerPoint file.**
There are two fixes. Ask for "a .pptx" by name, or open the deck you already have and use Download.

**Symptom: Slides isn't offered anywhere.**
On Team and Enterprise plans, an owner of the organization turns the feature on, so the fix is in that person's hands. The setting is under Organization settings > Artifacts.